**Q: Could my app skip embedding Zoom entirely and just send people to the Zoom app to join?**

Yes, through a deep link, which is a URL that opens the native Zoom app. The SDK Size Optimization guide in the Zoom plugin of Anthropic's knowledge-work-plugins repository presents it as an alternative when SDK size is prohibitive, using `zoomus://zoom.us/join?confno=` followed by the meeting number.

```swift
// iOS
if let url = URL(string: "zoomus://zoom.us/join?confno=\(meetingNumber)") {
    UIApplication.shared.open(url)
}
```

```kotlin
// Android
val intent = Intent(Intent.ACTION_VIEW, 
    Uri.parse("zoomus://zoom.us/join?confno=$meetingNumber"))
startActivity(intent)
```

The SDK size impact is zero. In exchange, the Zoom app must be installed on the device, and the user experience is less integrated.